The root project `CLAUDE.md` for a Claude Agent SDK agent can sit at `<cwd>/CLAUDE.md` or at `<cwd>/.claude/CLAUDE.md`. Here `<cwd>` is the directory passed through the `cwd` option, or the process's current directory when that option is unset. Project rules come from `<cwd>/.claude/rules/*.md` and also from `.claude/rules/*.md` in parent directories. All of these files load on the condition that `settingSources` (`setting_sources` in Python) includes `"project"`.